An angry founder hands his company's lawyer notes saying a reseller has "constantly and outrageously" emailed customers with false prices. He wants the letter to sound just as strong.

The drafting rules of `/demand-draft`, a skill in the litigation-legal plugin of Anthropic's claude-for-legal repository, point the other way. One rule is "Specificity over adjectives." Its example is that "On March 14, 2026, you sent X" beats "You repeatedly and improperly sent X."

The skill's reasoning is that "Adjectives are the draftsperson's tell that the facts are thin." A draft that follows the rule states what the reseller sent and on which date, in place of the founder's characterizations. A companion rule requires each factual assertion to map to a document, date or witness, so any email that the founder cannot yet back up is marked `[VERIFY: specific claim]` in the draft.